**`tool_id` links two blocks**

`tool_id`, nested under `caller`, connects a programmatic `tool_use` block in a Claude API response to its origin. Its value equals the `id` of the `server_tool_use` block for the code execution run whose script made the call. In the pair below, `srvtoolu_abc123` is the link. Direct calls come from no code execution run, and their `caller` is only `{"type": "direct"}`.

```json
[
  { "type": "server_tool_use", "id": "srvtoolu_abc123", "name": "code_execution", "input": { "code": "..." } },
  {
    "type": "tool_use",
    "id": "toolu_def456",
    "name": "query_database",
    "input": { "sql": "<sql>" },
    "caller": { "type": "code_execution_20260120", "tool_id": "srvtoolu_abc123" }
  }
]
```